Commands in Claude Code can end up running with no sandbox even though `sandbox.enabled` is `true`. That fallback happens when the sandbox can't start and nothing tells Claude Code to stop. On native Windows in strict sandbox mode (the mode that turns off retries outside the sandbox), the outcome differs: PowerShell commands are refused, apart from some excluded ones. Both outcomes belong to the `false` value of `sandbox.failIfUnavailable`, which is the default and therefore also what you get when the key is absent from your settings.